Adobe for Creativity can be used to batch edit photos, according to the plugin's listing in the Claude marketplace. The example prompt given there is "Batch edit these photos — make them warm, consistent, and cinematic." The request covers a whole set of photos and describes the wanted look with three adjectives. The plugin itself brings together Adobe Creative Cloud tools.